**Permitting a domain, a subagent type or a skill**

A Claude Code user may want to allow fetching from one website, block one kind of subagent, or approve a family of skills. Each need has its own permission rule. Domain matching is written with a `domain:` specifier on the WebFetch tool, as in `WebFetch(domain:example.com)`. Matching on subagent type puts the type inside an Agent rule, as in `Agent(Explore)`. Matching on skill name uses the Skill tool's rule, for example `Skill(deploy *)`.